During a weekend esports tournament, organizers notice that their Claude agent treats some tool calls differently from others. The developer has set permission policies on the bracket and scheduling tools, and she wants the admin dashboard to show permission information beside the agent's activity. Her first idea is to guess it from timing.

Claude Managed Agents puts permission information in event fields. Two of them are tied to permission policies: `evaluated_permission` and `evaluation`. A permission policy is a setting, configurable per tool, with the types `always_allow`, `always_ask` and `auto`.

Since Managed Agents exposes an event stream, the dashboard code that reads events is the place to look for `evaluated_permission` and `evaluation` and display them for the organizers.